**Does tool order matter when I send thinking blocks back?**

*My backend builds the `tools` array from a set, so the order shifts between requests. Will that invalidate earlier thinking on the Claude API?*

No. With preserved thinking, the Claude API runs a prefix check on each replayed `thinking` block to confirm that the conversation before the block is unchanged. That check compares `tools` as a set keyed by tool name. Sending `search, calculator` on turn one and `calculator, search` on turn two counts as the same tool set, so the replayed thinking stays valid. This holds when the tools are merely reordered and their definitions are left unchanged. You don't need to sort the array for the sake of this check.